**Q: I expected Anthropic to mint the credential my server sends to `auth.claude.com` for Linked billing. Who issues it, then?**

Your own identity provider does. In the Linked billing beta, your back end sends a client assertion to prove that a request to `auth.claude.com`, Anthropic's authorization server, comes from your app. A client assertion is a short-lived JWT that your identity provider issues to the back end. To tell Anthropic which issuer signs those tokens, open the app's **Client authentication** tab in the Claude Console and select the **Identity provider**, such as AWS, Google Cloud, or Kubernetes. If yours isn't there yet, click **Register a new issuer**, fill in the form, and click **Register**.